# Glossary for `ant apply` users

`ant apply` is the `ant` CLI command (version 1.30.0 or later) that creates and updates Claude API resources from files. These terms come up when using it.

**Plan.** The preview printed before anything changes. A first plan starts with a block headed "Resources will be created with", which gives `credentials` (for example `API key (ANTHROPIC_API_KEY)`), `host` (for example `api.anthropic.com`), `organization` and `workspace`. One row per file follows, such as `+ ./agents/summarizer.md  create`, and then a total such as `+ 1 to create`.

**Approval prompt.** The line `Apply these changes? (y)es / (n)o / (d)etails`, where an interactive terminal waits for an answer.

**Lockfile.** The file `claude-lock.json`, which maps each resource file to the ID it produced. The first run writes it into the current directory, so the command belongs at the repository root. Commit it: a later run, local or in CI, that cannot find this record creates the resources a second time.

**Hash.** A lockfile field that fingerprints what `ant apply` last sent. It reveals that a local file has been edited.

**Outside edit.** A change made to a resource without touching its file. For agents and skills, the command spots one by comparing the recorded version against the current version.

**Stamp.** A lockfile field. For every kind other than agents and skills, it records the `updated_at` timestamp used to spot outside edits.

**Text field.** The destination of the prose in a Markdown resource file. An agent's is `system`; an environment's or memory store's is `description`; a deployment's is the first message of each session. A vault has none, and a vault Markdown file with prose is refused.